`max_wait_seconds` takes an integer from `1` to `86400` and states, in seconds, the longest that a single wait can last. It's an optional property of the wait tool, which Claude calls while async tool results are pending on the Claude Messages API (Claude Opus 4.8 and newer models):

```json
{ "type": "wait_20261101", "name": "wait", "max_wait_seconds": 600 }
```

The API tells Claude the value and doesn't enforce it. Your application answers wait calls, so it also has to apply the limit.